**Q: Our org publishes a `verify` skill through the Skills API, and one team's repo has a `verify` skill too. Do I need to rename one before mounting the repo in Claude Managed Agents?**

Renaming isn't required, because name collisions are allowed. The repository's `verify` (from its root `.claude/skills/` directory) and the organization's `verify` both appear in the agent's list, at different paths. The agent's model, `claude-sonnet-5-5` for example, picks between them based on the request.

Two mounted repositories that ship a skill with the same name are handled similarly: both skills are announced to the agent, each with its distinct mount path. Repository skills are discovered only on Anthropic-hosted (`anthropic_cloud`) environments, under the `managed-agents-2026-04-01` beta.